The MuuMuu Domain plugin by GMO Pepabo lets users list, create, update and delete DNS records through conversation with an AI. Five of its tools cover this work. Two are for listing: `list-me-dns-records` and `list-me-dns-records-by-fqdn`. The other three make changes: `create-me-dns-record`, `update-me-dns-record` and `delete-me-dns-record`.